`notification_deadline` is a value recorded by the `ncr-writeup` skill in Anthropic's Claude for Manufacturing plugin after an escape, when a nonconforming part has reached a customer. It is a timestamp with its time zone, computed from `found_at` plus the contractual notification window, and it goes at the top of the notification draft. Where the window is not known, Claude is told to say so, not to guess, and to ask where the customer's terms are recorded, because an invented 48 hours that is really 24 is worse than an open question.